**Why moving a skill file alone triggers no reload**

Pointing an admin-provisioned skill at a new address does not make the Claude Office add-in reload it if the entry has a `sha256`; only that hash, `name`, or `description` matters. Inline entries lacking a hash are compared on `content`, `name`, and `description`, while hashless `url` entries are always treated as changed. Adding, removing, or reordering entries, or an earlier load failure, also triggers it, and beyond 200 only their number matters. Claude for M365 on third-party platforms uses these rules to decide when to reload the bootstrap `skills` array.